A developer who wants help with a repository has nothing to attach or upload, because files are read on demand when working in Claude Code. What the developer does supply is the project's location. Terminal users give it by running `cd path/to/your/project` before `claude`, so the session starts inside the repository. Claude Desktop users give it by picking the repository folder when they begin a new session in the "Code" tab.